Set a timer once `terraform apply` finishes for a Google Cloud bucket in Enterprise Frontier Safeguards (beta) customer-owned storage. The grants that `customer-bucket-setup-gcs.tf` created take 10 minutes to come into effect, and the next step belongs after that. If you script your setup, the next step is activating the bucket through the Admin API. Claude Console users click **Test setup** instead and watch for **Ready**.